**A grammar built from every tool**

Building a grammar from the complete tool list means that marking some tools for on-demand loading gives the Claude API no reason to compile it again. Claude 5.5 and earlier models work this way. On those models, an application can defer tools so that they load only when tool search finds them, and no grammar recompile follows from that choice. The two features being combined are `defer_loading` and strict mode.